**Chatty question, sorry! Our Monday digest was on hold over the holidays and skipped two Mondays. Are those two queued up somewhere, ready to go once I resume?**

Nothing is queued. A scheduled deployment in Claude Managed Agents (beta) does not backfill triggers it missed while paused. Once you unpause, it resumes from the next scheduled occurrence, which for you is the coming Monday.

```bash
curl -fsSL -X POST \
  https://api.anthropic.com/v1/deployments/$DEPLOYMENT_ID/unpause \
  -H "x-api-key: $ANTHROPIC_API_KEY" \
  -H "anthropic-version: 2026-10-21" \
  -H "anthropic-beta: managed-agents-2026-04-01"
```

If you want a digest sooner than Monday, start one yourself with a manual run, `POST /v1/deployments/{deployment_id}/run`, which creates a session immediately.